**Q: I like Claude Duet, but it asks for my approval at moments that feel off to me. Is that behavior final, and is there a way to tell someone?**

It isn't final. Anthropic's safety post, updated December 10, 2026, lists three parts of Claude Duet that are still changing: how often it asks for approval, how you sign in, and how well the sensitive-information checks tell what's private from what's harmless.

To give feedback, tell Claude Duet in plain words what you'd like to see or what went wrong. It will file a report for Anthropic's team.